**Who TestDino Plugins is for**

TestDino Plugins, the official plugins and integrations for TestDino, names its audience in its README: teams that run Playwright or other automated suites. Those teams want three kinds of material available to an AI agent: their CI results, their flaky-test history and their manual test assets. The agents given as examples are Claude Code, Cursor and Codex, and the aim is to reach this material without leaving the editor.